**Comparing `create-verification-skill` and `e2e` in the E2e plugin**

The E2e plugin, a testing plugin for Claude, comes with three parts: an E2e component that runs on the user's computer, `create-verification-skill`, and `e2e`. The last two both rely on the e2e testing tool, but the plugin's marketplace listing gives them different jobs.

| | `create-verification-skill` | `e2e` |
|---|---|---|
| Main job | Generates a skill and a feature map on top of e2e | Writes, migrates, runs and debugs end-to-end tests with e2e |
| Scope named in the listing | One project, through a project-local `verify-<app>` skill | Web, mobile, desktop and Electron tests |
| Role of `e2e mcp` | One way for an agent to exercise features, with tests as the other | The channel for driving apps live |

What `create-verification-skill` produces is meant for a later user, which the listing describes as "any coding agent". With the generated `verify-<app>` skill and feature map, that agent can launch the app, run a smoke doctor check, exercise the app's features and keep evidence.

The `e2e` item works on the tests themselves. Its approach mixes two ingredients, `agent.act` goals and locator assertions. It handles migration and debugging of tests as well as writing and running them.

The overlap between the two is `e2e mcp`, where MCP stands for Model Context Protocol. An agent using a generated verification skill can exercise features over it, and the `e2e` item uses it to drive an app live.